**Q: If I tell Claude about my `get_order_status` function, does Anthropic run it? And can Claude look up three orders at once?**

Anthropic does not run it; your code does. What you are describing is a custom tool on Claude Platform. You define it with a name, a description and an input schema. Claude asks to call the tool, then your application executes the function and returns the result to Claude.

As for three orders at once, parallel tool use covers that: Claude can call several tools in one response. Write your handler to expect more than one call per response, run each of them, and send the results back.